Cognition is the maker of Devin, the AI Software Engineer. According to the page for the webinar "Mastering Async Agents: Production Insights from Cognition Labs", the company uses Claude to deploy agents that work independently on complex tasks. The same page says this enables new workflows in which developers become supervisors rather than hands-on coders. Cognition co-founder Walden Yan is one of the webinar's two featured speakers, alongside Jeremy Hadfield of Anthropic.